**Why a repo's `isolatePeerMachines: true` no longer always holds**

*Our repository sets `"isolatePeerMachines": true` in `.claude/settings.json`. I told the team nobody can switch that off locally, since true beats false. A colleague says he did. How?*

Your rule described Claude Code before v2.1.361, when a `true` in `.claude/settings.json` applied over any `false`. The key makes Claude Code ask for approval before Claude's `SendMessage` reaches one of your sessions beyond the current machine.

From v2.1.361, three sources can cancel the shared file's `true` with a `false`: the `--settings` flag, a `.claude/settings.local.json` that git doesn't track, and managed settings other than the user-writable Windows HKCU registry. A `true` placed in managed settings, `--settings`, the local file, or user settings still applies over any `false`.